**Design note: `requestState` in an MCP upload for Claude**

*Context.* Our connector, listed in Claude's Connectors Directory, receives files with the experimental extension `io.modelcontextprotocol/files`, where breaking changes are expected. Claude calls the tool once with file details, the bytes go to our storage, and Claude calls again. `requestState` is the string that links the two calls. We create it, and Claude returns it unchanged.

*Contents.* The state is tied to the tool name, the arguments, each upload target, and the signed-in user's ID, and it records that we issued an upload request. The access token stays out, because it can change between the calls.

*Protection.* Two designs are valid. In the first, the contents live in storage that all our instances share, and `requestState` is a random ID that looks them up. In the second, the contents travel in the string, sealed with authenticated encryption under a key that every instance holds.

*Expiry.* The state lasts about an hour for one target and about two hours for several. Every target has to stop working before its `requestState` expires.

*Duplicate first calls.* Claude's first call can reach us more than once. We don't hand back an earlier answer. Each arrival gets a fresh target and a fresh `requestState`.

*Single use.* For a tool that is unsafe to run twice, the second call marks the state as used in one atomic write to shared storage. The mark stays until expiry, and a call that finds it already taken gets JSON-RPC error `-32602`. With the sealed design we mark a random ID sealed inside the contents rather than the string, since a different string can decode to the same contents.